A novelist's continuity checker, which compares every chapter of a long series, translates failures into friendly messages. Its developer has covered the published limits and still meets errors that match none of them.

Claude Managed Agents has limits and rules for workflows beyond the documented ones. A workflow (dynamic workflows, beta) is a program an agent writes to run many agents, and a run is one execution. Each such problem produces a `workflow_run.error`; what follows depends on when the server finds it:

- **Over a limit when the agent starts the run:** the start is refused, and there is no run.
- **Over a limit later:** the run can end with `unknown_error`.
- **Found after the start to break a rule other than a limit:** the run can end with `program_error`.

The developer logs every `workflow_run.error` and stops assuming that a run exists behind each one.